Before adding anything to Claude, Dev, who runs the website for an amateur choir, wants to know exactly what he would be getting. He has found Tinydot, a plugin in the Claude marketplace for writing, editing, reviewing and customizing tinydot sites, and he reads its list of contents.

The plugin contains three kinds of things. First comes one connector, named Tinydot, which connects to mcp.tinydot.com. Next are two skills: tinydot-content, for content editing and publishing tasks, and tinydot-sites, for times when the tinydot folder is not on the computer. Last are six slash commands: `/customize`, `/draft`, `/edit`, `/import`, `/review` and `/sites`. For the choir, Dev notes that `/draft` would create a new concert page, `/edit` would change an existing one, and `/sites` would list his sites with their URLs and page counts.